Suppose a developer wants Claude's summary of a sublease agreement to report who the parties are, what the property is, the term and rent, who is responsible for what, consent and notice rules, and any special provisions. Those six points can be written as plain strings in a Python list, here named `details_to_extract`:

```python
details_to_extract = [
    "Parties involved (sublessor, sublessee, and original lessor)",
    "Property details (address, description, and permitted use)",
    "Term and rent (start date, end date, monthly rent, and security deposit)",
    "Responsibilities (utilities, maintenance, and repairs)",
    "Consent and notices (landlord's consent, and notice requirements)",
    "Special provisions (furniture, parking, and subletting restrictions)",
]
```